**An agent that reads whole documents for one answer**

A property-management firm has an assistant that searches building manuals. Since moving from Claude Opus 5.5 to Claude Opus 5.6, it pulls in entire manuals to answer a question about one boiler setting.

On some tasks with search or document tools, Claude Opus 5.6 can read more than Opus 5.5, and sometimes more than the task requires. For work other than coding, add this text at the start of the system prompt:

```text
Keep each tool output small. Use narrow search terms and print only the few lines or the one section you need. Widen only if the first look misses. The reader sees only your final answer, not your research, so anything you found and left out is lost to them.
```

Apply the change to new conversations only, and check answer quality afterward. The text isn't recommended for coding.